**Code review: "Enable caching for speed"**

*The pull request adds caching to a Claude API application. Its description reads: "Faster than the number I recorded yesterday. Adds no cost, so it's safe. The PR also flips a limit I was experimenting with."*

**Comment 1: the baseline.** Yesterday's figure can't support this claim. Claude API latency shifts with traffic load and time of day, so some or all of the gap may have nothing to do with your edit. Please time the old and new setups side by side in one run, on the same tasks and from the same client.

**Comment 2: "adds no cost, so it's safe".** That phrase is a statement about dollars and tells us nothing about the answers. We can't call a change free, safe or incapable of altering output before the eval, our test of answer quality, says so. Caching gets no exemption, and neither do streaming or limits, because every workload differs. For this to count as a win we need the eval to show quality held and a measurement to show the wait fell on our own workload.

**Comment 3: two changes in one PR.** Split them so that each can be reverted separately. The limit you were only measuring belongs in the test runner or behind a flag.

**Comment 4: the summary.** When you resubmit, give seconds, quality and cost together. These are the same standards that `/claude-api latency-optimize` in the claude-api skill applies: any edit is a proposal until it has been measured.